*From someone porting code to the beta endpoint:* "My Java class imports `ToolBash20250124` and `ToolTextEditor20250728`. One code path is moving to `client.beta().messages()`. Are those tool classes still the right ones there, or is there a parallel set?"

There is a parallel set. In the Claude API Java SDK, `ToolBash20250124` and `ToolTextEditor20250728` are examples of the non-beta `Tool*` classes. They are imported from `com.anthropic.models.messages` and go with `client.messages()`:

```java
import com.anthropic.models.messages.ToolBash20250124;
import com.anthropic.models.messages.ToolTextEditor20250728;
```

Tool classes for `client.beta().messages()` follow the naming pattern `BetaTool*` and come from `com.anthropic.models.beta.messages`. For the path you're moving, look in that package for names starting with `BetaTool`, and switch `MessageCreateParams` to the beta package's version as well. The code that stays on `client.messages()` keeps its current imports.